Teams working on computer vision models, and on the high-quality datasets those models depend on, can find a matching tool in the Claude plugin marketplace. The tool builds on an open-source platform from Voxel51 called FiftyOne, and the plugin carries the same name: it is listed as the FiftyOne plugin.